**Q: Which environment variables should I check in my terminal before running Docker Compose commands for a self-hosted Claude Managed Agents database restore?**

Five of them matter. Compose passes three from your shell to the `cma-server` service, so work in a terminal where they aren't set: `ANTHROPIC_API_KEY`, `ANTHROPIC_AUTH_TOKEN` and `ANTHROPIC_BASE_URL`.

`COMPOSE_FILE` goes the other way. If you exported it for the stack, export it in this terminal too.

The fifth is `CMA_SANDBOX_WORKSPACE_KEEP`, the workspace retention setting that the restore temporarily sets to `0` in `.env`. An exported value overrides `.env`, so the exported one is the value to write down as your usual setting. Then unset the variable in the same terminal, which you also use later for `docker compose up --build -d`.